**Always-failing assertions in Agent Skill evals**

An always-failing assertion is one that fails in the runs with an Agent Skill and also in the baseline runs without it. Assertions are the verifiable statements that each eval output is graded against. Three explanations are worth checking: the assertion is broken because it asks for something the model can't do, the test case is too hard, or the assertion is checking for the wrong thing. Investigate which one applies and fix it before starting the next iteration of the eval loop.